`/reconciliation` is a command in the Finance plugin for Claude. It compares GL (general ledger) balances against subledger balances, bank balances or third-party balances, and it identifies the reconciling items. The plugin's marketplace listing states that all outputs, which include those of this command, should be reviewed by qualified financial professionals before use in reporting or filings.